**Abstract class errors on my Zoom Windows Meeting SDK listener. How many methods do I have to override?**

That depends on the interface. The `zoom-meeting-sdk-windows` skill in the partner-built Zoom plugin (anthropics/knowledge-work-plugins) gives these counts of required virtual methods for the Zoom Windows Meeting SDK: 6 for Auth, 9 for Meeting and 13 for Custom UI. The skill traces abstract class errors to missing virtual method implementations. Its file `references/interface-methods.md` has complete lists of all the required methods and explains how to avoid those errors. The skill's documentation is based on SDK v6.7.2.26830.